A product that needs truly live media stream ingestion, or continuous audio at lower latency, should go to `rtms` rather than uploading microphone chunks from a browser one after another. Chunked uploads suit a lightweight demo or a constrained fallback and are a poor first pick for real live transcription. That routing rule is a guardrail in the browser microphone scenario of `scribe`, the Zoom Scribe skill in the partner-built Zoom plugin for Claude.